Some organizations have policies against installing third-party apps, some teams need tighter permissions than the official Claude app has, and others work through AWS Bedrock or Google Vertex AI. In any of these cases, or simply out of a preference not to install the official app, a team can build its own app and keep full control over permissions and access. Claude Code Action (`anthropics/claude-code-action`) supports this as using a custom GitHub App.